**Report a problem**, the bug-report item in the Claude Code VS Code extension's command menu, is subject to organization policy. When your organization's policy turns product feedback off, the extension leaves the item out of the menu altogether. The command menu is the list that opens after clicking `/` in the prompt box, and under such a policy you won't find a report entry there, even on Claude Code v2.1.229 or later, where the item otherwise exists.